Marcus maintains the configuration for his company's Claude apps gateway on AWS. He created the group `team-platform-and-data` for a developer shared between two teams and appended its policy below the two team policies in `gateway.yaml`. The developer, who also belongs to `team-platform`, still can't use the data team's model.

Order is the problem. By default the gateway applies the first policy under `managed.policies` that matches, so `team-platform` wins before the pair's entry is reached. The pair's policy has to come above the single-team policies, and its `availableModels` list, the model ids a developer may use, has to contain both teams' ids. Each id maps to a team's Bedrock application inference profile.

```yaml
managed:
  policies:
    - match: {groups: [team-platform-and-data]}
      cli: {availableModels: [platform-claude-opus-4-8, data-claude-opus-4-8], enforceAvailableModels: true}
    - match: {groups: [team-platform]}
      cli: {availableModels: [platform-claude-opus-4-8], enforceAvailableModels: true}
```

Marcus keeps the `team-data` policy and the `match: {}` catch-all below these.